A request that asks for an "industry deep dive" or a "market landscape" uses wording that one skill in the market-researcher agent plugin is written to respond to. The same holds for "thematic research", "sector analysis", "industry report" and "sector overview". These six phrases are the stated triggers for sector-overview, the landscape-report skill in Anthropic's anthropics/financial-services repository on GitHub.